**Keeping an MCP client's tool list current**

Once a server announces with `notifications/tools/list_changed` that its tools have changed, a Model Context Protocol (MCP) client wants the updated list. The usual reaction is to ask for it, including the standard `_meta` fields for protocol version, client capabilities and, normally, client identity. Notification followed by a fresh request forms a refresh cycle. Under protocol version 2026-07-28, the request that completes the cycle is `tools/list`:

```json
{"jsonrpc": "2.0", "id": 5, "method": "tools/list", "params": {"_meta": {"io.modelcontextprotocol/protocolVersion": "2026-07-28", "io.modelcontextprotocol/clientInfo": {"name": "example-client", "version": "1.0.0"}, "io.modelcontextprotocol/clientCapabilities": {"elicitation": {}}}}}
```